Project data in Claude Cowork is kept in one of two places on Team and Enterprise plans, depending on where the session runs. For local sessions, in which Claude's work runs on the user's computer, the data is stored on that computer. For sessions in the cloud, which run on Anthropic's infrastructure, projects are saved with the member's Claude account.